Aisha, a platform engineer, has blocked out an hour to write a reusable `/deploy` command for her team in Claude Code. Before she starts, she wonders whether somebody has already built the same thing.

That is worth checking, and Claude Code has a quick way to do it. A skill is a reusable prompt that runs as a slash command, and skills get bundled and shared as plugins. The `/plugin` command browses what is available and installs in one step:

```
/plugin
```

Aisha types it, scrolls through the list and looks for something that covers deployment. If a suitable plugin exists, she installs it from there, and five minutes of browsing has saved the hour of building. If nothing fits, she writes her own.